**I run the SSH hosts, and we cap logins per user. I assumed that one Claude Desktop connection is one login. Is that right for Windows laptops?**

No. With the OpenSSH client, a Windows device running Claude Desktop signs in to the host of an SSH remote session at least twice each time it connects or reconnects. Every terminal adds one more sign-in. If the host itself runs Windows, it needs at least one more sign-in each time.

These sign-ins stay open together, so they all count against a per-user login limit at once. Leave room in the limit for the two or more connection sign-ins, the extra sign-ins that a Windows host needs, and one for each terminal.